A query can use up every tool round that the Model Context Protocol (MCP) Kotlin tutorial client allows while Claude's latest response still asks for more tools. The client then keeps that response's text, leaves the extra tool requests unrun and reports the cutoff. The user has two remedies: ask a narrower question, or increase the `MAX_TOOL_TURNS` constant that limits the loop. In the chat output, this situation appears as `[Stopped after 10 tool-use turns]`.